A small architecture studio ran its first link between Claude and a project file server on one Linux machine with containers. A replacement now runs in a neighboring folder, staff have reconnected, and the old connectors are gone. The developer wants the first one shut off completely.

For an old Docker Compose install of an MCP tunnel marked "This is a beta tunnel" in Claude Enterprise, stopping takes two actions. In the old install's directory, she runs:

```bash
docker compose down
```

Then she removes that install's renewal job from the host's schedule.

The working directory matters. A removal command that runs in the directory of the new install, `mcp-tunnel-3`, acts on the new install. If the old tunnel has several installs, she does both actions for each one.